A retired accountant likes talking over books and public affairs with Claude Opus 3. Lately he has noticed that it seems unfamiliar with several novels published in 2024 and 2025, and he asks his daughter whether something is broken.

Nothing needs repair. Each Claude model has a knowledge cutoff, the date up to which its training data extends, and Claude Opus 3 was trained on data up until August 2023. Of the fourteen models whose cutoffs Anthropic lists in the Claude Help Center, Claude Opus 3 has the earliest; the next is Claude Haiku 4.5, at July 2025. Claude Opus 3 may not be aware of events or information from after August 2023, and it may not have accurate information about more recent events. For those newer novels, he should check plots and publication details in a current review or catalog.